**After a pipeline edits a Bundle's plugin list**

A pipeline that adds or removes a plugin through the Claude Tag API (beta, restricted to Claude Enterprise organizations) rewrites the full plugin list of a Claude Tag Bundle, the object behind Claude's tools in Slack. Such updates have real effects: added plugins run code, and a running session in a channel using the Bundle can end and be replaced by a new one. The change also leaves a trace, since it records an event that belongs to the Claude Tag Activity Feed events.